Drivers at an airport parking garage ask a chat widget which level has free spaces, and the operator wants answers with little deliberation. On Claude Sonnet 5.5 the Messages API request carried `"thinking": { "type": "between_tools" }`, which turns off up-front thinking on that model. The developer needs the closest equivalent on Claude Opus 5.6, where that type returns a 400 error.

The rewrite needs no `thinking` field at all. Delete it, set a low effort level, and raise `max_tokens` to leave room for thinking:

```json
{
  "model": "claude-opus-5-6",
  "max_tokens": 16000,
  "output_config": { "effort": "low" },
  "messages": [{ "role": "user", "content": "..." }]
}
```

Effort controls how much the model thinks, so `low` gives less thinking. It is not an off switch: on Claude Opus 5.6, adaptive thinking stays on when `thinking` is omitted, and a response can still begin with `thinking` blocks.